A freelancer who maintains a restaurant's menu-translation widget clicks an old browser bookmark for `console.anthropic.com` and lands on a different domain. He wonders whether he mistyped something or reached the wrong site.

He is in the right place. On January 12, 2026, the Claude Console moved to `platform.claude.com` as part of Anthropic's Claude brand consolidation, and `console.anthropic.com` began redirecting there. The redirect is automatic, and Anthropic stated that existing bookmarks and links would continue working. His bookmark and the links in his handover notes for the restaurant needed no urgent change.

For new notes, he can write `platform.claude.com` directly. The developer documentation sits alongside the Claude Console at `platform.claude.com/docs`, where it launched on November 19, 2025.